# Reference card: why the MCP connector omits an image

With the beta header `mcp-client-2026-11-21`, the MCP connector (the Messages API beta feature that calls remote Model Context Protocol servers) returns images produced by MCP tools. Certain conditions suppress an image. Some do so every time, and others only make it possible.

| Condition | Image left out? |
| --- | --- |
| The request lacks `mcp-client-2026-11-21` | Always |
| The tool reports an error | Always |
| The model is Claude Mythos Preview, or Claude 4.7 or earlier | Always |
| The deployment is Microsoft Foundry hosted on Azure | Always |
| The image is animated or very small | Can be |
| The format is something other than JPEG, PNG, GIF, or WebP | Can be |
| The images are too large or too numerous | Can be |
| A fallback model took over before the tool returned the image | Can be |
| The request turns on tool result clearing | Can be |
| The request includes a tool or MCP server that the API recognizes as a health or finance service | Can be |
| The organization or workspace uses customer-managed encryption keys, Access Transparency, or zero data retention | Can be |

The "can be" rows are examples of such cases and may not cover all of them.

An omission does not stop the response. A `text` block takes the image's place inside the `mcp_tool_result` content, and Claude receives the same substitute that the developer sees. It states that an image was left out, in wording that may differ over time. An application that searches for a fixed sentence can therefore break. Checking whether each block's `type` is `image` holds up regardless of the wording.